**Q: I'm new to Claude Code plugins. If a plugin relies on other plugins, do I need to switch each of those on by hand first?**

Not if they're installed. When a plugin declares dependencies, `claude plugin enable` enables them together with the plugin you named.

Some situations make the command fail instead. If a dependency is not installed, enable fails and prints the `claude plugin install` command for each missing dependency, which you can run before trying again. If a dependency is blocked by your organization's plugin policy, enable fails and names the blocked dependency. It also fails when a dependency is set to `false` at a scope with higher precedence than the one you're enabling at.